Display, logging and debugging are what the name and version reported by a peer in the Model Context Protocol (MCP) 2026-07-28 are meant for. Whoever sends those values chooses them, and MCP performs no verification. Two uses are discouraged at the SHOULD NOT level: altering how a client or server behaves according to them, and trusting them in a security decision. The warning applies to two keys in the `_meta` metadata field, `io.modelcontextprotocol/clientInfo` on requests and `io.modelcontextprotocol/serverInfo` on results.